**I'm on the free plan and mostly use Claude on my phone. Is Research something I can use, or is it desktop-only?**

The phone isn't the obstacle, but the plan is. Research, the Claude feature that runs multiple searches on your question and returns a cited answer, is available to users on paid Claude plans: Pro, Max, Team, or Enterprise. It is not limited to desktop. With one of those plans you can use it in Claude on the web, in Claude Desktop, and in Claude Mobile. If you move to a paid plan, also make sure web search is turned on, because Research needs it to function.